Thousands of employees in a 14,000-person insurance business were using capabilities powered by Claude when Anthropic published its customer case study on their company. Field development engineers there build the capabilities with Claude Code. The company is DXC Technology, which runs core systems for insurance carriers, brokers and third-party administrators.